# How to Complete the Ethics Exercise in AI Fluency for K-12 Educators

The ethics lesson of AI Fluency for K-12 Educators, a Claude Academy course, includes a two-part exercise called "Articulate your ethical line as an educator." The result is a short personal stance on AI use.

**Step 1: Pick your tension.** The lesson offers six ethical tensions, meaning concerns that AI use can raise for a teacher: dependency, de-socialization, bias, student agency, equity of access and environmental impact. Select one or two that feel most important or most unresolved to you right now. You may also name a concern that is not on the list.

**Step 2: Say why it matters.** Write a quick note on why the concern matters in your context, thinking about your role and the students you serve.

**Step 3: Draft three commitments in your own words.** Keep your chosen concern in mind for each one.

1. Name the decisions that you will not delegate to AI. The lesson's examples are final judgment, relational feedback and high-stakes evaluation.
2. State when AI is useful to you or your students, for instance to practice, explore ideas or get unstuck, without worsening the tension you named.
3. Describe what you will do when you are unsure whether an AI use is ethical.

**Step 4: File the commitments.** Add them to the context document that you made during the course's lesson titled The 4D Framework.

**Step 5: Come back to them.** The course treats ethical AI use as continuous work, so revisit the commitments whenever your students, your context or your tools change.